Claude Managed Agents is available on Amazon Bedrock, separately from the Messages API that the `bedrock-mantle` endpoint serves. It has its own endpoint, its own client, its own setup, and its own permission policy defaults. Because of that separation, the features listed as unsupported on `bedrock-mantle` don't describe Claude Managed Agents. The region table for the Messages API doesn't apply to it either; Claude Managed Agents has a separate list of AWS regions.